Tweaks is what a user opens in a Claude animation artifact to retype the on-screen text, and it saves as the user goes. A dashboard artifact is edited differently: the user turns on editing, retypes a title or caption, and then saves. Claude Motion is in beta on Team and Enterprise plans, and Claude Data, which makes dashboards, is on paid plans (Pro, Max, Ultra, Team, Enterprise).